**How do I confirm that Claude Code picked up my `attributionProject` value?**

*I set it and ran `claude -p` as a test. Saw nothing. Did it fail?*

That test can't tell you, since `claude -p` and SDK runs never print the confirmation. Start an interactive Claude Code session instead. At startup you'll see a line giving the claude.ai Project used for usage reports and the file that supplied it:

```text
This session names claude.ai Project 4b1d7e2a-9c3f-4e8a-b6d1-2f5a7c9e0b13 for usage reports (~/.claude/settings.json)
```

Whenever that line contains a UUID, compare it with the address of a Project you're able to open and make sure the two match. The `attributionProject` key requires Claude Code v2.1.305 or later, and reporting by Project needs a Claude Enterprise plan with eligibility for Project tags.